**Worked example: a morning with the RingCentral plugin for Claude**

The RingCentral plugin in the Claude marketplace on claude.com is listed for work with RingCentral phone and Team Chat. Its description covers reviewing calls, voicemail, SMS and faxes; finding colleagues; and managing messages, tasks, notes, events, teams, webhooks and Adaptive Cards. This hypothetical morning follows one authenticated RingEX Phone user through three of the plugin's skills, as the listing describes them.

**Step 1: checking faxes.** The user wants to see what has arrived by fax. The fax-inbox skill shows recent faxes from the user's fax inbox as a clickable list. Once one is selected, the skill reads back who sent it and when. Cover-page text is read back too, but only when it is available.

**Step 2: finding the right person.** The fax concerns another department, and the user remembers a colleague's job title but not the name. The colleague-lookup skill can search on job title, as well as on name, department or phone number. It looks across both the company directory and the user's personal contacts. If more than one person matches, the skill disambiguates between them.

**Step 3: following up on a call.** Yesterday the user spoke by phone with someone and promised an email. The call-followup-email skill retrieves that recent call from the user's RingEX call history, resolves who the other party was and finds their email address, and turns the call into a follow-up email draft. Sending is an optional step, so the result can remain a draft.